**Comparing the markers used in employment-legal setup**

The `cold-start-interview` skill of the `employment-legal` plugin (in the `anthropics/claude-for-legal` GitHub repository) instructs Claude to label incomplete or doubtful information in several ways. The labels have different triggers.

| Marker | When it applies |
|---|---|
| `[PENDING]` | A field still unanswered when the user pauses setup |
| `[PLACEHOLDER]` | A question the user deliberately chose to leave open |
| LIMITED DATA flag | Only a document the user chose to skip, not a question the interview skipped on them |
| `[premise flagged — verify]` | A user-stated legal fact that conflicts with Claude's understanding or with pasted material |

`[PENDING]` belongs to an interrupted interview. On a pause, Claude is to write a partial configuration to `~/.claude/plugins/config/claude-for-legal/employment-legal/CLAUDE.md`, headed by this comment:

```
<!-- SETUP PAUSED AT: [section name] — run /employment-legal:cold-start-interview to resume -->
```

The skill specifies that `[PENDING]` is distinct from `[PLACEHOLDER]`.

A placeholder has to reflect a decision by the user. Ahead of writing the configuration, Claude must review the interview, name each question that was skipped or answered with a placeholder, ask whether the user wants to fill any now, and wait for the reply. A configuration with silent gaps is never to be written.

The `[premise flagged — verify]` tag concerns accuracy instead of completeness. When a user supplies a rule citation, statute number, case name, deadline, threshold, jurisdiction or registration number that can be sanity-checked, Claude is to check it before recording it. If a conflict turns up, Claude raises it with the tag and asks the user to confirm which version goes in the profile.